# Troubleshooting Amazon Bedrock credentials in Claude Desktop on 3P

These entries cover Claude Desktop on 3P (the third-party inference deployment of Claude Desktop) configured for Amazon Bedrock.

**Requests return an authorization error with a newly created bearer token.** Creating the API key in the Amazon Bedrock console isn't enough. Allow the `bedrock:CallWithBearerToken` action for the key's underlying IAM principal. This approach has no per-device preparation: the key goes in the managed configuration.

**In-app AWS sign-in or token refresh is blocked by the firewall.** Both reach `oidc.<sso-region>.amazonaws.com` and `portal.sso.<sso-region>.amazonaws.com`, where the region is the value of `inferenceBedrockSsoRegion`. With the SSO keys set, the **Egress** section of the in-app configuration window lists these hosts automatically. The browser step also needs the AWS access portal (`*.awsapps.com`) and, if Identity Center is federated, the external identity provider.

**The app can't run `aws sso login` for a named profile.** It looks for the AWS CLI in the launch environment's `PATH`, the user's login-shell `PATH`, and standard install locations such as `/usr/local/bin` and `/opt/homebrew/bin` on macOS. For a CLI installed anywhere else, set `inferenceBedrockAwsCliPath` to the executable's absolute path.

**The named profile is stored in a custom folder.** Point `inferenceBedrockAwsDir` at the directory containing the AWS configuration files whenever they aren't in the default location.

**A named profile works locally but not in an SSH remote session.** In that kind of session, Claude Code signs in on the host rather than on the device. Give every host a profile with the same name, and when that profile needs a sign-in, have the user sign in to it on the host.